An alerting service at a travel company matches Claude security controls by their readable names, such as "Single sign-on (SSO)". A reviewer asks whether those labels are safe to use as keys.

They are not. In the Compliance API's Security posture results response, `display_name`, `current_value` and `desired_state` are English display text whose wording can change. The stable key is `id`, for example `sso_enabled` or `directory_sync_enabled`, which is the same for every organization and never changes. Alert rules and history tables should use `id`, leaving the text fields for people to read.

The alert template must also handle missing values. `current_value` is `null` on a manual control or when no value was read. `desired_state`, the recommended value, is `null` when there is none for that organization, as in this example:

```json
"id": "allowed_invite_domains",
"desired_state": null
```